**How many second chances does a replaced refresh token get?**

One at most, and only for 30 seconds. With Linked billing on Claude Platform OAuth (beta), a refresh at `auth.claude.com` replaces the customer's refresh token. The first time the replaced token arrives again within 30 seconds, you get a new access token and refresh token, and the pair that never reached you is revoked. That recovers a refresh whose answer was lost.

Two cases inside the window get `invalid_grant` while the customer's connection stays in place:

- The token was under 30 seconds old when it was replaced, even on its first resend.
- The token arrives any later time after that first resend.

Past 30 seconds, a resend ends the connection.